**What goes inside `input_examples`**

`input_examples` takes an array of example input objects and can be left out of a user-defined Claude API tool entirely. The examples show Claude how to use the tool, and each must be valid against the tool's `input_schema`. For a `get_weather` tool with a required `location` string and an optional `unit` of `celsius` or `fahrenheit`:

```json
"input_examples": [
  {"location": "San Francisco, CA", "unit": "fahrenheit"},
  {"location": "San Francisco, CA"}
]
```

Consider the field for complex inputs, nested objects or format-sensitive parameters. A clear `description` remains the higher priority.